To analyze or manage ads on Instagram placements from Claude through Windsor.ai, the relevant skill is the Meta Ads one, which covers Facebook and Instagram placements together and is named facebook-ads. LinkedIn Ads, Pinterest Ads and Snapchat Ads have matching skills called linkedin-ads, pinterest-ads and snapchat-ads. These platform skills ship in the Claude marketplace plugin Windsor.ai for Social Ads.